A cut point, in keep-tail compaction on the Claude API (beta header `compact-2026-09-04`), is a position that the developer picks in the message history. Everything earlier than that position goes into the compaction request and gets summarized. The message at that position and all later ones are withheld from the request and kept. The choice lives entirely in application code: the API condenses each message it is given, and it has no parameter for flagging turns that should survive verbatim.